On earlier Claude models, a developer controlled thinking manually through `budget_tokens`, a mode called extended thinking. With Claude Opus 4.8, the amount of thinking is left to the model, and the developer influences it through the effort parameter. A Claude API request that sets no effort gets `high` on this model. The name for this model-directed behavior is adaptive thinking.